**When Claude declines a Slack request that involves a Grid-shared channel**

Suppose you ask Claude in Slack for something that requires it to act in a channel spanning several workspaces of a Slack Enterprise Grid, and it turns you down right where you asked. Retargeting the request at a single-workspace channel fixes this, and so does moving the whole conversation into such a channel. The phrasing varies because Claude composes the refusal itself, but in Claude Tag the reason it can give reads "Claude isn't available in channels shared across your Enterprise Grid".